A plant controller wants to choose how large a disagreement between two hour estimates must be before it is flagged. Some of his tool-change times are also guesses, and he is unsure whether to enter them.

The `quote-build` skill in Anthropic's Claude for Manufacturing plugin reads the limit from one line under `### Machining data` in the `## Plant context` block:

```
Variance flag threshold: <percent>
```

If the line is absent, the skill uses 15% and prints "15% — default threshold, not plant-set" wherever a flag depends on it.

His guesses can go in with a tag. A value marked `Basis: assumed` in the `Machine classes` or `Cutting data` table is still used, and it is labelled assumed on every operation it touches. The skill treats it as the plant's number, recorded as a guess.